**Quick labels versus careful reviews**

Ramón's team uses one Claude API integration for two jobs: tagging incoming emails and reviewing quarterly financial models. He has been adding "be quick" or "think very hard" to the prompts to set the depth.

The beta Claude API has a setting for this, `output_config.effort`, which sets how much effort the model puts into its response. The valid values are `low`, `medium`, `high`, `xhigh` and `max`. Higher levels may result in more thorough analysis but take longer.

For email tags he can send:

```json
{"output_config": {"effort": "low"}}
```

For the financial reviews, where waiting is acceptable:

```json
{"output_config": {"effort": "xhigh"}}
```

The field is optional. The beta `POST /v1/messages/count_tokens` endpoint also accepts `output_config`, so it can stay in the body when Ramón counts tokens.